**Q: I'm new to MCP. If a server uses the "stdio" transport, what port does my client connect to?**

A: Your client starts the server itself instead of connecting to a port. In the stdio transport of the Model Context Protocol (MCP), specification version 2026-07-28, the client launches the MCP server as a subprocess, and the two programs talk over that child process's standard streams. The server reads JSON-RPC messages from its `stdin` and writes JSON-RPC messages to its `stdout`. From the client's side, that means writing to the child's `stdin` to send something and reading the child's `stdout` to receive what the server says.